**From individual Claude Console account to first IP allowlist call: questions and answers**

An IP allowlist limits which network addresses can reach an organization's Claude resources while it is on. The Claude Admin API has beta endpoints for reading and replacing that list.

*I have an individual Claude Console account. Can I start now?*
Not yet. Set up an organization first, and then get a credential for it.

*Will the key I already have work?*
For reading the list, possibly. A Claude Console organization accepts a Console Admin API key, an access token with the `org:admin` scope, or a personal key or service account key. A personal or service account key qualifies only if it isn't scoped to a workspace and its linked account has the admin role. To replace the list, use an access token.

*I exported my token. Why is the SDK still sending my key?*
The Anthropic SDK and the `ant` CLI look for a token in `ANTHROPIC_AUTH_TOKEN` and a key in `ANTHROPIC_API_KEY`. The key wins when both variables are set. Unset `ANTHROPIC_API_KEY` and the token is used.

*Do I have to opt in to the beta?*
Each request carries the `anthropic-version` header and `anthropic-beta: admin-ip-allowlist-2026-10-22`. The SDK and the `ant` CLI add the beta header themselves.

*Which call enables the allowlist once my ranges are ready?*
None does. The Admin API edits the ranges but can't switch the allowlist on or off. A person who manages the allowlist, such as an admin or owner, does that on the settings page in the Claude Console (or in claude.ai).